**I assume Claude leaves things like my health or religion out of its memory unless I opt in. Right?**

That's right. Anthropic's August 25, 2026 announcement says that, by default, Claude does not store topics about personal or sensitive subject matter in memory. The areas it names are health, race, ethnicity, religious beliefs, politics, and gender identity, along with other similar areas, so the list is not exhaustive. This is the default behavior, and it applies unless you choose to turn on the memory setting called "include sensitive topics in memory," which starts out off.